**Manage access**, a button on the smart reports page (**Analytics > Smart reports**) in Claude Enterprise, is where a delegate's reporting scope gets changed. A delegate is a member allowed to run smart reports, which show how the organization uses Claude, without being an admin. Changing the person's selections replaces their previous scope with the new one. Reports the delegate already ran stay available to them. The button is visible only to Owners, Primary Owners, and custom roles holding both the **Analytics** and **Identity & Access** permissions.